The default for `output_config.effort`, the Claude API setting that controls thinking depth, is not the same on every model. Claude Opus 5.6, Claude Sonnet 5.6 and Claude Opus 5.5 use `medium` when a request sets no effort. Claude Opus 5 uses `high`. Code written with the Anthropic Ruby SDK that relies on the default therefore gets whichever level belongs to the model named in the request.